**Checking whether a local copy of a memory is stale**

To tell whether a local copy of a memory is out of date, a client can hash the UTF-8 bytes with SHA-256 and compare the lowercase hex result, 64 characters, with the server's digest. This works because no normalization happens on the server, and the locally computed hash can also serve as a precondition value on update. Whether `view` is `basic` or `full`, the server's digest is present as `content_sha256` in the Anthropic Terraform provider's `anthropic_beta_bedrock_memories` data source.